Rafael administers developer tooling for a logistics company. The plugin team publishes two Claude Code marketplaces, `stable-tools` and `latest-tools`, that point at different branches of the same plugin. People were told to pick one themselves, and several production engineers ended up on the experimental track. He wants the pilot group on early builds and everyone else on tested ones.

An admin can assign release channels to user groups instead of letting users choose. The tool for this is `extraKnownMarketplaces`, the settings key an administrator uses in managed settings to register a marketplace. Rafael gives each group the matching entry: the pilot group receives the entry for `latest-tools`, and the other groups receive the entry for `stable-tools`.

Background auto-update is off for these marketplaces by default. Setting `"autoUpdate": true` on an entry in managed settings turns it on for everyone who receives those settings.